**Q: Our pipeline hands secrets to tools through a pipe. Does `ant` accept that, and is there a catch?**

The Claude API's `ant` CLI accepts it through two global flags: `--api-key-stdin` reads an API key from standard input, and `--auth-token-stdin` reads a bearer token.

The catch is that either flag consumes all of standard input. A command using one of them can't also take its request body as a JSON or YAML document on stdin, so the body has to be given with flags:

```bash
printf '%s' "$KEY" | ant beta:agents create \
  --api-key-stdin \
  --name "My Agent" \
  --model '{id: claude-opus-5-6}'
```

Here the pipe carries only the key, while `--name` and `--model` describe the agent (a beta resource).